## Worked example: which model writes the session title?

Claude Code runs background tasks, such as generating session titles, on a model it picks by default. Behind an LLM gateway, that default depends on the connection method, which also governs the model IDs, `anthropic-beta` values and request fields sent. The three methods are the Amazon Bedrock or Google Cloud's Agent Platform format, the Anthropic Messages format, and sign-in to a Claude apps gateway, Anthropic's self-hosted gateway. None of the developers below has set `ANTHROPIC_DEFAULT_HAIKU_MODEL`, which would pin the background model under any method.

**Asha uses the Amazon Bedrock format.** Her background tasks run on the default Sonnet model. Once a main model is selected, they run on that main model. The Agent Platform format follows the same rule.

**Ben uses the Anthropic Messages format with `ANTHROPIC_AUTH_TOKEN` set.** His titles come from the main model.

**Carla uses the Anthropic Messages format with an Anthropic Console key.** Her key is in `ANTHROPIC_API_KEY` and `ANTHROPIC_AUTH_TOKEN` is unset, so Claude Code uses the default Haiku model. A Console key supplied by `apiKeyHelper` has the same effect.

**Dev signs in to a Claude apps gateway.** Claude Code works down a list:

1. Haiku 4.5, if the gateway offers it and the `availableModels` and `deniedModels` settings allow it.
2. Otherwise, the newest Haiku that the gateway offers and those settings allow.
3. With no such Haiku, the main model.

Suppose `deniedModels` excludes Haiku 4.5 and the gateway offers another permitted Haiku. Dev gets the newest such Haiku. From v2.1.295 through v2.1.353, Claude Code had no middle step and used Haiku 4.5 or else the main model.